# Build Failure Retrospective: Adding Context Editing to a C# Agent

**Background.** A support agent written with Anthropic's official C# SDK sent all of its requests through `client.Messages.*`. A developer set out to add context editing, a beta feature configured through the request's `ContextManagement` property.

**What happened.** The file imported only `Anthropic` and `Anthropic.Models.Messages`, and the compiler could not find `BetaContextManagementConfig`. The developer then added `using Anthropic.Models.Beta.Messages;` beside the old import, and the name `MessageCreateParams` became ambiguous.

**Causes.**

1. Configuration types for context editing and for compaction are beta-endpoint types. Their home is `Anthropic.Models.Beta.Messages`, and they work with `client.Beta.Messages.*`.
2. The SDK declares `MessageCreateParams` in both message namespaces, so a file that imports both has two candidates for one name.
3. The team had treated the change as one new property. In this SDK the client path selects the whole family of types: non-beta types for `client.Messages.*`, beta types for `client.Beta.Messages.*`.

**Resolution.** The request moved to a file that imports only the beta message namespace, and it is now sent through `client.Beta.Messages.*`:

```csharp
using Anthropic.Models.Beta.Messages;

var parameters = new MessageCreateParams
{
    // other request fields omitted
    Betas = ["context-management-2025-06-27"],
    ContextManagement = new BetaContextManagementConfig
    {
        Edits = [new BetaClearToolUses20250919Edit { Keep = new BetaToolUsesKeep(3) }],
    },
};
```

`Keep` is an optional setting, as are `Trigger` and `ClearAtLeast`. The beta value must be `context-management-2025-06-27`; `compact-2026-01-12` belongs to `BetaCompact20260112Edit`.

**Follow-up.** Before choosing imports for a new feature, the team now settles which client path will receive the request and takes the `MessageCreateParams` that matches it.